**Matching an output goal to a Claude API setting**

A target that spans every step of an agent loop is expressed with a task budget. A firm ceiling that Claude doesn't write past is a different need, and `max_tokens` meets it. Responses that carry no thinking text come from a third place, the `display` field inside `thinking`, given the value `"omitted"`. That last choice affects only the text held in thinking blocks, so it is not a way to limit output in the Claude API.